Starting from a person's name, one of Anthropic's sample applications for the Claude Agent SDK searches the web across LinkedIn, GitHub and news, then compiles what it finds into a single-page resume in `.docx` format. This application is the Resume Generator demo, part of the `anthropics/claude-agent-sdk-demos` repository. Anthropic means it to be run locally for development, not put into production or used at scale.